**Which Claude models work with on-demand compaction?**

*Is this only for the newest Opus? We still run `claude-sonnet-4-6` in places.*

`claude-sonnet-4-6` is covered. On-demand compaction, the beta feature (header `compact-2026-09-04`) that summarizes a conversation when your app asks, supports these model IDs:

- Fable: `claude-fable-5-2`, `claude-fable-5-1`, `claude-fable-5`
- Mythos: `claude-mythos-5-2`, `claude-mythos-5-1`, `claude-mythos-5`, `claude-mythos-preview`
- Opus: `claude-opus-5-6`, `claude-opus-5-5`, `claude-opus-5`, `claude-opus-4-8`, `claude-opus-4-7`, `claude-opus-4-6`
- Sonnet: `claude-sonnet-5-6`, `claude-sonnet-5-5`, `claude-sonnet-5`, `claude-sonnet-4-6`
- Haiku: `claude-haiku-5-5`

To verify a model from code, call the Models API with the beta header and read that model's `capabilities.compaction`.